**Q: 429 when firing my Claude Code routine. How long do I wait?**

Check the `Retry-After` header on the response, which indicates when the window resets. HTTP 429 with error type `rate_limit_error` from the experimental routine fire endpoint, `POST https://api.anthropic.com/v1/claude_code/routines/{routine_id}/fire`, means you reached an hourly fire limit for either the routine or the account.

A routine, which is a saved configuration in Claude Code on the web, accepts up to 30 fires per hour, shared across API fires, the web UI's **Run now** button, and one-shot re-arms. An account can make up to 100 API fires per hour across all routines, so a lightly used routine can still return 429 when your other routines have used up the account's allowance. Have your caller wait as `Retry-After` indicates before sending again.